**Troubleshooting: memory store calls return 403 in a limited sandbox**

**Applies to:** Claude Managed Agents (beta, header `managed-agents-2026-04-01`), code running in a `limited` cloud sandbox.

**Symptom 1: a memory write through the Claude API returns 403.**
The restriction is already active. It covers creating, updating or deleting memory stores or memories, archiving a memory store, and redacting a memory version. Key ownership makes no difference here, since keys from the session's organization and from another organization both get 403.

**Symptom 2: a memory read through the Claude API returns 403.**
Check which organization owns the key. When it is not the session's organization, reading memory stores, memories or memory versions is refused. The same key also gets 403 when it reads agents, sessions, environments or deployments, or when it reads or archives vaults or vault credentials. These read errors reach sandboxes in stages from December 14, 2026.

**Symptom 3: switching from an API key to an access token changed nothing.**
Claude API access tokens are rejected in the same cases as API keys. Other kinds of Claude credentials that belong to another organization are no workaround either, as they fail on every restricted call.

**What still works.**
The memory store rules concern Claude API calls only. Stores mounted under `/mnt/memory/` remain available to the agent as files, and it can read and write them to the extent that each store's access mode permits. If the goal is for the agent to record something in a mounted store that allows writing, a file write under that path is outside the restriction.